**Q: Two Claude accounts. Claude Academy picked the wrong one. How do I switch?**

Claude Academy connects to whichever Claude account or organization you are signed in to at claude.ai at the moment you authorize it. If you have several accounts or organizations, the one active at claude.ai is the one Academy gets.

To use a different one:

1. Sign out of claude.ai.
2. Sign back in with the account you want Academy to use.
3. Go to Claude Academy and try signing in again.

The change has to happen at claude.ai, because that is where the authorization takes place.